**Update Bundle Repositories: validation of added entries**

Update Bundle Repositories checks that each added entry is in a connected GitHub organization and, if it names one repository, that the GitHub App reaches it. "Added" means that a current read doesn't return the entry in the same list. Narrowing `acme/*` to `acme/api` qualifies, as does sending a name that only an earlier read returned. Should the API refuse any entry, nothing from the request is stored. These rules apply in the Claude Tag API, a beta limited to Claude Enterprise organizations.